The design-playground template belongs to the playground skill in the Playground plugin, published in the GitHub repository anthropics/claude-plugins-official. A playground is a self-contained HTML file with interactive controls, a live preview and a prompt output that the user copies back into Claude. This template covers playgrounds about visual design decisions. Its scope takes in components, layouts, spacing, color, typography, animation and responsive behavior.